If a request sent twelve messages to be summarized, all twelve disappear from the application's history and one assistant message replaces them. Nothing is appended to the old transcript. Editing the summary text or trimming its signature is not allowed, since the block must go back as the API produced it. On the next call, Claude reads the summary at the spot the block occupies, followed by any newer messages in their original form. This swap is how a conversation resumes with a `compaction` block from on-demand compaction, a Claude API beta enabled by the `compact-2026-09-04` header.